Pinning down the Slack thread behind a Claude Tag remote session in the Compliance API takes two values, because a thread's identifier is unique only inside its channel. Slack and the Activity Feed call that identifier `thread_ts`; it is the first message's `ts`, for example `1700000000.000100`, and it is null for a whole channel or direct message. The enclosing conversation has an ID like `C0456EFGH` for a channel or `D0789JKLM` for a direct message. In the `slack` object from `GET /v1/compliance/apps/sessions/remote`, these are `thread_id` and `channel_id`.